`sampleRate` and `channel` are audio parameters of `client.setAudioParams` in the `@zoom/rtms` SDK. In the partner-built Zoom plugin's RTMS SDK Quickstart, `sampleRate` takes an index: 0 is 8kHz, 1 is 16kHz, 2 is 32kHz and 3 is 48kHz. The `channel` value is 1 for mono or 2 for stereo, and stereo is available only with the OPUS codec (`codec: 4`).

```javascript
client.setAudioParams({
  contentType: 2,
  codec: 4,          // OPUS (default)
  sampleRate: 3,     // 48kHz
  channel: 2,        // Stereo (only with OPUS)
  dataOpt: 2,
  duration: 20,
  frameSize: 960
});
```